**Smallest edit, with application left to the owner**

Closing a regulatory gap in a policy calls for the smallest possible edit, not a rewrite of the entire document. Putting that edit into the actual policy is a job for the policy owner, and the tracker entry for the gap stays open until the redraft has been applied and approved. Those three boundaries limit what `/policy-redraft` does; it is a skill of the regulatory-legal plugin, published in Anthropic's claude-for-legal repository on GitHub.